A student preparing for his Evidence final asked for cards without pasting in any of his own material, and several cite cases he has never read. He wonders whether he can start memorizing. The citation check in the flashcards skill of the law-student plugin (anthropics/claude-for-legal) says to verify first.

When cards are generated from model knowledge rather than from material the student pasted, the rule and any case or statute cited on the back were generated by an AI model and have not been verified. Before memorizing such a card, he should confirm it against his outline, his casebook, or a research tool such as Westlaw or CourtListener. The skill states its reason in one sentence: "A wrong card drilled to mastery is worse than no card."